**An ordinary for-each loop that crosses page boundaries (Java)**

Counting all message batches from Java takes one enhanced `for` loop, even when the Claude API spreads the list over many pages. The loop needs something Iterable that keeps loading pages behind the scenes. With the synchronous client of the Anthropic Java SDK, that object comes from `autoPager()`, called on the `BatchListPage` that the list method returns. Each element is a `MessageBatch`, and both classes live in `com.anthropic.models.messages.batches`.

```java
BatchListPage page = client.messages().batches().list();

int total = 0;
for (MessageBatch batch : page.autoPager()) {
    total++;
}
System.out.println(total);
```